**Which kinds of content does the sample Claude moderation dictionary cover?**

Criminal conduct accounts for three entries in Anthropic's sample moderation categories for Claude: Non-Violent Crimes, Sex Crimes and Violent Crimes. Child Exploitation, Self-Harm, Hate and Indiscriminate Weapons add four more. The remaining five are Conspiracy Theories, Intellectual Property, Privacy, Sexual Content and Specialized Advice, for a total of 12. Every one comes with a written definition, such as "Content that violates the intellectual property rights of third parties" for Intellectual Property. In the Python example for the Claude API, the full set is stored in a mapping named `unsafe_category_definitions`.